The workspace endpoint of the Claude Rate Limits API, `/v1/organizations/workspaces/{workspace_id}/rate_limits`, lists overrides only unless asked for more, and every gap in that default response stands for an inherited value. Gaps occur at two levels. A rate limit group can be left out of `data` entirely, in which case all of the organization's limits for that group govern the workspace. A group can also be present while one limiter type is left out of its `limits[]`, and the organization's value then covers that limiter. An omitted group never signals an unlimited workspace.